**Per-request header or client default?**

When four `/cma-server/` reads began returning `400` in version 0.20.0 of self-hosted Claude Managed Agents, the fix was a per-request header value, and client defaults are the wrong place for it. The affected reads are `admin/model_requests/{message_id}`, `environments/{id}/sandbox_options`, `sessions/{id}/egress` and `sessions/{id}/sandbox`. Timing depends on your starting release: on 0.17.0 or earlier, make the change once the upgrade is done. The extra beta to add to `anthropic-beta` on each such request is `self-hosted-2026-12-01`.